An equity analyst has two companies and one chief executive to look into before a meeting, and she wants all three profiles started together. With the Archil EDGAR demo from anthropics/claude-quickstarts already polling through `./start.sh`, she opens another terminal:

```sh
./fanout.sh "Tesla" "Venture Global (NYSE: VG)" "Sanjit Biswas, CEO of Samsara"
```

`fanout.sh` starts one session per argument, each a company or a person, on the agent and environment recorded in `claude-lock.json`. Meanwhile `start.sh` streams every sandbox's log, so she can watch progress.

When an analyst agent finishes, its five-line summary is the last message in the session, and `fanout.sh` prints the command for reading it. The full report is on the Archil disk at `reports/<session>/report.md`, readable from any machine that mounts the disk.